**One Claude API integration for Lambda, EC2, ECS, and EKS?**

*Our team has a bit of everything: some Lambda functions, a few EC2 boxes, ECS tasks, and an EKS cluster. Do I need four separate auth integrations for the Claude API? And what exactly is the token that STS hands back?*

A single integration covers all four. With Workload Identity Federation (WIF), the workload calls the AWS STS `GetWebIdentityToken` API, which returns an OIDC token that AWS has signed. The token asserts the caller's IAM identity. The call relies on ambient AWS credentials, meaning the credentials that the workload already has in its environment. Because the API uses those ambient credentials, the same Claude API integration serves Lambda, EC2, ECS, and EKS alike.